**Placing an upload at `/data.csv` in a new session**

Once a file has been uploaded and has an ID, a Go program can have it mounted at a chosen path such as `/data.csv` as the Claude Managed Agents session is created. The ID and the path travel together as one file resource. In the Anthropic Go SDK's beta API, that resource is an `OfFile` entry in the `Resources` field given to `client.Beta.Sessions.New`.

```go
session, err := client.Beta.Sessions.New(ctx, anthropic.BetaSessionNewParams{
    Agent:         anthropic.BetaSessionNewParamsAgentUnion{OfString: anthropic.String(agent.ID)},
    EnvironmentID: environment.ID,
    Resources: []anthropic.BetaSessionNewParamsResourceUnion{{
        OfFile: &anthropic.BetaManagedAgentsFileResourceParams{
            FileID:    file.ID,
            MountPath: anthropic.String("/data.csv"),
        },
    }},
})
```